A quiz-competition app has an assistant that formats question packs. The developer has restricted its network and trimmed its tools, and now considers storing the answer key beside the questions, reasoning that nothing can get out.

Claude Managed Agents (beta) doesn't make that promise. Its security settings lower risk but do not remove it. Network limits leave one path open: an agent can put any data it is allowed to read into its own reply or into tool output. If contestants can see those replies, they could end up seeing answers.

The rule for the sandbox, where `bash` and the file tools run, is to keep out any data that must never leave it. The question packs can go in, and the answer key stays elsewhere.